**Q: One of my leads shows a reply timestamp later than today. That's a bad record, not a hot lead, correct?**

Correct, by the rule Anthropic's Small Business plugin gives its skills. The plugin's "Absent is not zero" file states that "A date later than today is corrupt." The danger lies in recency scoring, which reads a future date as maximally recent, so bad records float to the top. In one instance the file lists, a future-dated reply made a lead look like the hottest in the pipeline, when the record was corrupt and there had been no recent contact at all. Skills are told to compare every date against today before scoring it and to treat anything in the future as empty.